**How do I look up one of my Managed Agents if all I have is its ID?**

Call Get Agent, a beta endpoint of the Claude API for Managed Agents. It is a plain `GET` request to `/v1/agents/{agent_id}`, with your agent's ID in place of `{agent_id}`, and it retrieves that one agent. On the Claude API the documented call is:

```bash
curl https://api.anthropic.com/v1/agents/$AGENT_ID \
    -H 'anthropic-version: 2026-10-21' \
    -H 'anthropic-beta: managed-agents-2026-04-01' \
    -H "Authorization: Bearer $ANTHROPIC_API_KEY"
```

A successful call comes back with status 200 and a JSON object describing the agent. The documented sample includes its name, system prompt, model settings, tools, skills and version number.